During an afternoon deploy, an SRE named Marcus keeps a kitchen timer on his desk so he remembers to ask Claude Code, again and again, whether the staging health checks have passed.

Session-scoped scheduled tasks replace the timer. Claude Code manages them with three tools. `CronCreate` schedules a prompt within the current session, either recurring or one-shot, so Marcus can have Claude repeat the health-check prompt or run a single prompt later on. `CronList` lists all session-scoped scheduled tasks, letting him see what is set up. `CronDelete` cancels one of them by its ID once the deploy is finished. These tasks are scoped to the session in which they are created. Cloud scheduled tasks on claude.ai are a separate feature, handled by the `RemoteTrigger` tool behind the `/schedule` command.